**Desktop applications in the Zoom plugin's macOS Video SDK scenarios**

The Zoom plugin is a partner-built Claude plugin kept in the anthropics/knowledge-work-plugins repository on GitHub. Its purpose is to help plan, build and debug Zoom integrations, and part of its job is routing a user to the right Zoom reference without a full read of the documentation tree. One of those references is a short document for the Zoom Video SDK on macOS, titled "macOS High-Level Scenarios" and stored at `partner-built/zoom-plugin/skills/video-sdk/macos/scenarios/high-level-scenarios.md`.

Five kinds of application appear in that document, in this order:

1. Pro desktop collaboration client
2. Broadcast control workstation
3. Support command center
4. Creative studio review rooms
5. Internal operations and runbooks

Each one is described in two short points.

The first scenario, the pro desktop collaboration client, centers on how participants are arranged on screen. Its participant layout is split into multiple panes and comes with advanced controls. The user experience is designed for the desktop, with "share-heavy sessions" as the stated target.

The second scenario, the broadcast control workstation, is written from the host's side. It is a dashboard from which the host moderates the session and controls the layout. Command channels can be added so that operator commands are issued at runtime, and the document marks these channels as optional.

Layout figures in both descriptions, but differently. The collaboration client presents it as a multi-pane arrangement of participants, while the broadcast workstation lists layout control as one of two functions of the host dashboard, alongside moderation.